`/worker/events/stream` is the session response that a proxy has to pass through as it arrives when Claude Code self-hosted runners reach `api.anthropic.com` through that proxy. Runners are the processes you deploy inside your own network to run cloud sessions in a self-hosted environment, which is in public beta on Team and Enterprise plans. When a runner picks up a session and Claude never answers the first message, this proxy configuration is the thing to fix. Raising the runner's timeouts doesn't help.